`tasks/update`, the JSON-RPC method that carries a client's input to an asynchronous MCP task, names its target with the `taskId` parameter. Under SEP-2663, the Tasks Extension proposal created 2026-04-27, a server SHOULD return a JSON-RPC error when that `taskId` does not correspond to a known task. A successful update, by contrast, is acknowledged with an empty result. SEP-2663 has Final status and is preserved as a historical record, so the current Model Context Protocol specification supplies the authoritative requirements.